**The ppt-template command in the financial-analysis plugin**

Anthropic's GitHub repository anthropics/financial-services, titled Claude for Financial Services, bundles skills, slash commands and data connectors into vertical plugins. One of them, the financial-analysis plugin, includes a slash command called ppt-template, whose definition lives at `plugins/vertical-plugins/financial-analysis/commands/ppt-template.md`. Its job is to take a PowerPoint template that the user supplies and turn it into a reusable, self-contained PPT template skill.

The front matter at the top of the file states the command's purpose, its argument and its tools:

```yaml
---
description: Create a reusable PPT template skill from a PowerPoint template file
argument-hint: "[path to .pptx or .potx file]"
allowed-tools: ["Read", "Write", "Bash", "Glob"]
---
```

The argument hint names two accepted file types, .pptx and .potx, and the user passes the path to one such file. The list of allowed tools has four entries: Read, Write, Bash and Glob.

The detailed procedure is kept outside the command file. The command instructs Claude to load a separate skill, ppt-template-creator, with this call:

```
skill: "ppt-template-creator"
```

Loading it brings in the full skill instructions, and Claude is told to follow the workflow found there to analyze the template and generate the new skill. Two different skills are therefore involved in each run. The ppt-template-creator skill already exists and supplies the method, while the PPT template skill is the new product, built from the user's own PowerPoint file.